A production scheduler sees a job with no output recorded and assumes that it never ran. Yet inspection has measurements filed against that job.

The data-consolidate skill (Claude for Manufacturing plugin) looks for this before it calls a record Class 6, the mismatch class for one-sided records. It checks whether another source records the very activity whose absence made the record one-sided: an NCR (nonconformance report), inspection rows or a lot citing a production work order with no output. Where one does, the record remains Class 6 but carries `contradicted_by`, which names that source and record, and every consumer of the dataset treats it as an exception. The scheduler's job would point to the inspection rows.

The check has a limit: downtime or maintenance on a machine with no production does not contradict anything.